**Credential inventory for a corrected Claude Enterprise MCP tunnel**

When an install of a Claude Enterprise MCP tunnel stored the wrong domain or ID and has been fixed, several credentials are left over. In the table, the correct tunnel is the one the install should use, and the wrong tunnel is another tunnel that became involved. An Owner means a person with the Owner or Primary Owner role, who opens a tunnel's page from **Organization settings > Tunnels** in claude.ai.

| Item | Where it is handled | Outcome |
|---|---|---|
| Setup tokens obtained for the correct tunnel | Correct tunnel's page, under **Setup tokens** | An Owner revokes each one in every case, except those already revoked |
| Tokens that the install or its added hosts used on the wrong tunnel | Wrong tunnel's page | An Owner revokes them, but leaves any that an install of the wrong tunnel still uses |
| Certificate authority (CA) with the install's fingerprint | Wrong tunnel's page only | Kept if another install there prints the same fingerprint, otherwise revoked by an Owner |
| `tunnel-setup` Secret (Helm) | Cluster | Deleted if present |
| Old connect token Secret (Helm) | Cluster | Deleted only if a new connect token was stored, using the name recorded earlier |
| `mcp-tunnel` Secret (Helm) | Cluster | Kept |

The two wrong-tunnel rows are skipped when no other tunnel is involved. The CA row carries the most risk, because any install that still uses a revoked CA has its requests fail immediately. An install with another install name uses that name in place of `mcp-tunnel`.

For a research preview tunnel (its page shows a **Beta** badge or **Beta token**, or has no **Connect tokens** section), these rules apply only on release 3.0.0 or later.